**Five ways to reduce Zoom API rate-limit pressure**

A Zoom integration can strain its rate limits less in five ways. It can keep cached copies of GET responses. It can receive webhooks in place of polling. It can read paginated list endpoints, and it can spread bulk create calls over several users. For Quality of Service data it can rely on QSS, which pushes telemetry. These five items make up the "Best Practices" of the rate-limiting strategy guide in the Zoom plugin's rest-api skill, published in anthropics/knowledge-work-plugins.